Automatic seat assignment in Claude for Government gives a person who joins an organization the first of these seat tiers that applies:

1. The tier that one of their directory groups is mapped to.
2. The tier marked **New members start here** on the Tiers page.
3. The tier with a **Limit** (an allocated number of seats), a free seat, and the lowest **Sort order**.

If the mapped tier or the marked tier is full, the person gets no seat, even when a different tier has one free.